When a Claude Messages API conversation grows to its token threshold and the API automatically summarizes it, the summary arrives first in the assistant response's `content` array. Ordinary blocks, such as a `text` reply, come after it. The summary string is stored in a field named `content` on that first block, whose type is `compaction`. Threshold compaction (beta header `compact-2026-01-12`, edit type `compact_20260112`) returns it in this shape:

```json
{
  "type": "compaction",
  "content": "Summary of the conversation: ..."
}
```